Spend limits and rate limits are the two custom controls that each Claude Platform workspace can have. A spend limit puts a cap on the workspace's spending per month. A rate limit restricts one of three per-minute measures: requests, input tokens or output tokens. Both kinds are meant to protect against overuse and to keep the distribution of resources fair.